**Two tool error codes in the Claude Messages API**

A developer who handles errors from the Claude Messages API may need the type behind a tool error code. An `error_code` of `"tool_reference_unresolved"` marks the object as a `ToolReferenceUnresolvedErrorDetails`. When the code reads `"tool_name_conflict"` instead, the object is a `ToolNameConflictErrorDetails`. Both are small objects that consist of that one string field.

```json
{"error_code": "tool_reference_unresolved"}
```